An optometry group's app turns eye-exam records into plain-language letters. To try Claude Fable 5.2 through the Claude API, a developer proposes routing those records through a workspace that stores requests for a month.

The group's Business Associate Agreement (BAA) has to be read first. If it covers protected health information (PHI) only when zero data retention (ZDR) is used, PHI must not go through a workspace with 30-day retention. Claude Fable 5.2 is a Covered Model, so it requires that retention unless the organization qualifies to use it with zero data retention.

To use PHI with a model that requires 30-day retention, the group contacts Anthropic support (https://support.claude.com) or its account team about a separate HIPAA-ready organization. No exam records should be sent until support or the account team confirms that the organization is ready.